Claude Desktop 18.35363.0 was the version from which x64 installs on Windows on Arm computers changed architecture. As the v18.35363.2 release notes (2026-12-04) reported, from 18.35363.0 on, the x64 version of Claude running on such a computer moved to the Arm version at its next update. The change concerned Windows on Arm computers that had the x64 version installed.